**Can `claude self-hosted-runner` keep going for a while after SIGTERM? I don't want attached sessions cut off the moment we stop the process.**

Use the `--defer-shutdown-max-min <minutes>` option, which Claude Code 2.1.238 added on August 20, 2026. When the runner receives SIGTERM, the termination signal, it continues serving the sessions attached to it. After the number of minutes you gave, it parks whatever is left and then exits.

```bash
claude self-hosted-runner --defer-shutdown-max-min 10
```

The `10` here is only an example value. With it, the runner keeps serving attached sessions after SIGTERM, parks any that remain once 10 minutes have passed, and shuts down. The value is in minutes, so pick one that suits how long your sessions need.